Working code for two legal summarization tasks lives in one place. A developer may want to see contract summarization with Claude implemented in full, or may want an example of summary indexed documents, the retrieval method where Claude ranks per-document summaries against a query. Both are available at https://platform.claude.com/cookbook/capabilities-summarization-guide, which is the Claude Cookbook's summarization recipe.